`"drop_block"` is the degrade-and-continue value of `prefix_mismatch_behavior` on the Claude API. Models with preserved thinking (Claude Fable 5.1, Claude Haiku 5.5 and Sonnet 5.5+ are examples) require a replayed thinking block to match the system prompt, tools and messages that came before it. When an earlier edit breaks the match, `"drop_block"` lets the request be served and does not fail it. The price is the reasoning located after the edit point, which is lost. In production it serves as a stopgap and is set explicitly under the field's header.